An Anthropic organization is created for you at sign-up for Claude Platform on AWS, and it is always a new one. If your company already has an Anthropic organization, that organization can't be converted for use on this platform. Amazon Bedrock differs here: neither `bedrock-mantle` nor `bedrock-runtime` requires an Anthropic organization at all.